Supermetrics, a European marketing data startup with a Claude connector for marketers, accessed two Claude models at the time of Anthropic's case study on the company: Claude Sonnet 5 and Opus 5. It reached both through Google Cloud's Agent Platform. The company also held zero-retention agreements with its model providers and its cloud providers at that time.